Exit code 1 in an nf-core pipeline is a general error, according to the troubleshooting reference of the nextflow-development skill in Anthropic's bio-research plugin. The fix it gives is to check the `.nextflow.log` file for details. The same reference notes that most pipelines retry automatically before failing, first with 2x the resources and then with 3x.